**Ctrl+O** expands the language server diagnostics in a Claude Code terminal conversation. With a code intelligence plugin installed, which connects Claude Code to a language server for one language, an edit by Claude to a file that the server handles produces only a summary beginning `Found N new diagnostic issues`. The individual issues aren't printed in the conversation. Pressing **Ctrl+O** lets you read them yourself.